**The life of a Claude Platform user profile, from creation to deletion**

A user profile represents one end customer of a business that builds on the Claude API. Its opaque `uprof_` ID travels on that customer's requests, so that Anthropic can apply a restriction or a ban to one profile instead of the whole organization. Each stage of its life has a rule to learn.

*Who may manage it.* The credential that creates or manages profiles must hold a sufficient role, and the requirement depends on who owns it. A person qualifies as a developer, admin, owner, or primary owner in the organization. A service account qualifies as a developer or admin, and that role can be held in the organization or in the workspace.

*Creation.* Profiles are created with `POST /v1/user_profiles`. When that request times out, the SDK can retry it, so a single create call may produce two profiles. The ID in the response is the only one to store and send. The extra profile does no harm and can be deleted.

*Attachment to a workspace.* Setting `user_profile_id` in a Create Workspace or Update Workspace call ties a workspace to one profile. From then on, each inference request through that workspace has to carry that profile's ID. The API rejects a request that names another profile, and it also rejects one that names none.

*Deletion.* Attachment changes how a profile ends. While it is attached to a workspace, it can be deleted only after that workspace has been archived. Archiving is permanent, so removing such a profile also means giving up the workspace for good.